**New to Claude Managed Agents here. Which files am I looking at in the Field monitor quickstart, and what job does each one do?**

Two files are shown, and they split the work cleanly. The first, `agent.md`, defines the agent itself: its name, model, tools and Notion server in the frontmatter, followed by the instructions for scanning software blogs and writing the brief. The second, `deployment-weekly-field-digest.yaml`, defines when and how that agent is run: the weekly schedule, the opening message, the budget and the vault list.

The deployment ties the two together with one line:

```yaml
agent: "./agent.md"
```

It also points at `./environment.yaml`, but the quickstart doesn't show that file's contents. To change what Field monitor does, edit `agent.md`; to change its timing or spending cap, edit the deployment.